A contractor building a sales-call bot has a signed token in hand but is unsure how to pass it to Zoom's Linux library, or when it is time to enter the meeting.

With the Zoom Meeting SDK for Linux, the code includes `auth_service_interface.h` and calls `CreateAuthService(&m_pAuthService)` to get an `IAuthService`. It registers an event listener with `SetEvent`, puts the JWT in `AuthContext.jwt_token`, and calls `SDKAuth(param)`. The listener answers the timing question: in the example from the Zoom plugin for Claude, the authentication-complete callback calls `JoinMeeting()` on successful auth.

```cpp
#include "auth_service_interface.h"

IAuthService* m_pAuthService;

void OnAuthenticationComplete() {
    JoinMeeting();  // Called on successful auth
}

void AuthMeetingSDK() {
    CreateAuthService(&m_pAuthService);

    m_pAuthService->SetEvent(
        new AuthServiceEventListener(&OnAuthenticationComplete)
    );

    AuthContext param;
    param.jwt_token = token.c_str();  // Your JWT token
    m_pAuthService->SDKAuth(param);
}
```

Here `token` holds the contractor's JWT, and the listener is registered before `SDKAuth` is called.